The memory summary is the single place where the Claude app's memory feature, introduced by Anthropic on September 11, 2025, captures all of Claude's memories for a user to view and edit. In settings, users can see exactly what Claude remembers from their conversations, and they can update the summary at any time by chatting with Claude. When told what to focus on or ignore, Claude adjusts the memories it references.